`"settings_unknowable"` and `"settings_invalid_key_set"` are two `skip_reason` values on Claude Code's `claude_code.retention_sweep` OpenTelemetry event (v2.1.227 or later), which reports on the cleanup of old transcripts and application data. The first means a settings source couldn't be read or parsed, so `cleanupPeriodDays` or `desktopSessionCleanupPeriodDays` might hold a value Claude Code can't see. The second means the settings have validation errors while one of those keys is explicitly set, so using the default could delete or keep files against that setting. For either value, fix any settings error that `/status` reports on that machine so that a later session can sweep.